Team management in Zoom Contact Center includes Create a team, Update a team, Move a team and Delete a team, plus assigning and unassigning supervisors and agents. The classic OAuth scopes reference in the Zoom plugin for Claude (anthropics/knowledge-work-plugins) places those eight APIs under `contact_center_team:write:admin`. Viewing team information, meaning getting a team and listing teams, parent teams, child teams, supervisors and agents, belongs to `contact_center_team:read:admin`.